**Reviewing a colleague's prep commit for removing a Claude Tag channel. What am I checking for?**

Removal with Anthropic's Terraform provider (Claude Tag API, beta, Claude Enterprise organizations only) takes two applies, and this commit is the first. Confirm two values and where they sit: `deletion_protection = false` at the resource's top level, and `enabled = false` inside `settings`.

```hcl
resource "anthropic_beta_claude_tag_slack_channel" "incidents" {
  slack = {
    workspace_id = "T01ABCD2EFG"
    channel_id   = "C0123456789"
  }

  deletion_protection = false

  settings = {
    enabled = false
    # keep the channel's other settings here
  }
}
```

The `enabled` change is there because the API usually refuses a removal while Claude is on. With a restricted compliance configuration, removal works while Claude is on, so `enabled` should stay untouched. The second apply removes the channel, and that can't be undone.